IDC Quanta, the Claude marketplace connector for IDC's research library, has seven tools under the `qda` prefix:

```
qda_qda_execute_query
qda_qda_export
qda_qda_gather_context_for_dataset
qda_qda_list_attributes_values
qda_qda_list_datasets
qda_qda_list_libraries
qda_qda_list_profiles
```

Each name starts with the doubled form `qda_qda_`. Four of the seven names contain `list`, and the remaining three refer to executing a query, exporting and gathering context for a dataset. These seven are part of the connector's 24 tools in total.